**Where in my Ruby code does replacing the messages list actually count as taking control of the conversation from Anthropic's tool runner?**

Location decides it. The Ruby SDK's tool runner (beta) normally appends assistant messages and tool results to `runner.params[:messages]` for you, and "taking over message history" means your code manages that history instead. Reassigning `runner.params[:messages]` has that effect only when the assignment happens inside an `each_message` or `each_streaming` block. Calling `feed_messages` from inside one of those two blocks also takes over.

Outside those blocks, for example between two `next_message` calls, neither action is a takeover. By the time `next_message` returns, the runner has already appended that turn's assistant message and tool result. If you intend to own the history, make the change inside `each_message` or `each_streaming`.